**What do our Windows laptops need for Cowork to run in Claude Desktop on 3P?**

Claude Cowork needs hardware virtualization on any device. On Windows it also needs the Virtual Machine Platform feature, and it requires the app to be installed from the `.msix` package. Installing that package takes administrator rights.

Run the Cowork readiness check on each hardware model you have. Package the app and test automated deployment with the team that manages your devices, and leave time for that work. These steps belong to environment setup when you move from Claude Enterprise to Claude Desktop on 3P, the deployment that uses a third-party provider for inference.